`compaction` is an optional Claude Messages API parameter, typed `BetaCompactionConfig` or null in the beta reference. Setting it on `POST /v1/messages` turns the call into a compaction request: the conversation in `messages` is summarized, and the response holds only the resulting `compaction` block, with `stop_reason` `"compaction"`. Later requests send that block first in `messages`, in place of the messages it summarizes. The parameter cannot be combined with `context_management`.